Thinking-block cleanup at a model switch, whether done by stripping the blocks or by rebuilding the history from what each model was shown, duplicates work that the Claude API already does. The API leaves out whatever blocks the current model cannot read, so the cleanup has no benefit. It does have a price under preserved thinking: the removal counts as an ordinary prefix break (an edit to earlier history), and the reasoning is gone for good when the conversation returns to the original model. Blocks taken from the middle of the history are reported as `predecessor_missing`.